The Claude Enterprise seat migration, which converts Standard and Premium seats to usage-based Claude Enterprise seats, comes with a disruption at the time of transition. Users may be unable to access Claude while Anthropic moves the organization to the new consumption model. Once the migration is complete, all employees, meaning the Primary Owner, Owners and Users, should log out and log back in. Doing so refreshes the experience and ensures that legacy settings are not cached.